The Compliance API activity feed, read with `GET /v1/compliance/activities`, has four activity types that follow a Claude Code agent proxy credential through its life. `ccr_agent_proxy_credential_created` marks a new credential, `ccr_agent_proxy_credential_updated` marks a change to its settings, `ccr_agent_proxy_credential_rotated` marks the replacement of its secret material, and `ccr_agent_proxy_credential_deleted` marks its removal. An agent proxy credential holds a secret that the proxy injects into requests that Claude Code sessions send to approved external services. The feed's `activity_types[]` query parameter filters activities by type and cannot be combined with `exclude_activity_types[]`.